`search_threads` is the mail tool that fills the Watch List in the business-pulse skill of Anthropic's Small Business plugin, working against Gmail or Microsoft 365. The skill runs three searches with it. Urgent threads use the query `is:important OR is:starred` over the last 7 days. Customer escalations are found with terms like "escalation," "complaint," "cancel," "refund" and "urgent," also over the last 7 days. Time-sensitive requests combine `is:unread` with keywords like "deadline," "ASAP" and "today."